The Case bucket in Enterprise Frontier Safeguards (beta) stores Safety Cases, which are Anthropic's requests to investigate messages, and their related files under four prefixes. On Amazon S3 they are:

- `review-cases/` has one file per Safety Case, read by triage and reviewers.
- `review-notices/` has one file per Safety Notice that Anthropic writes as a file, read by triage and reviewers.
- `transcripts/flagged/` has a Transcript of each message in a case, read by reviewers.
- `review-responses/` has your response file for each case, written by reviewers.

Anthropic recommends splitting access by prefix so that triage staff don't see prompts and responses.